# Design note: paths around skill scanning in Claude Desktop on 3P

Skill scanning in Claude Desktop on third-party (3P) uses a model to check skills for signs of malicious content when a user saves them in the app. An administrator who relies on it should know which content reaches a session without a scan. Four such paths follow from where a skill came from and when it arrived.

**Distributed plugins.** Plugins from marketplaces and from the organization plugins directory aren't scanned, and neither are the skills inside them. Administrators can stop users from adding marketplaces of their own. On versions before Claude Desktop 20.10192.0, plugins that users upload also go unscanned.

**Earlier saves.** Anything that users saved before scanning was turned on stays unscanned until the user next saves it. Returning to an earlier version with **Roll back** doesn't trigger a scan.

**Edits on disk.** If someone changes the files of a skill or plugin directly on the device, the app doesn't scan those changes.

**Skills outside the app.** Skills that were never saved in the app fall outside scanning. Claude Code skills in `.claude/skills` folders on the device are an example, and a Code session in Claude Desktop loads them too.

These four paths concern whole skills, plugins, and edits. Separate gaps exist inside a scanned item: files skipped because of their names, such as PNG images, and the contents of files that the scan can't open, such as compiled programs.